The `ID` returned by `client.Beta.Agents.Create` in the C# SDK is worth saving, because a Claude Managed Agents (beta) agent is persistent. An application creates the agent one time and from then on refers to it by that ID, for example as the `Agent` value of a new session. If agents or environments have to be created in code, the creation calls belong in setup, and the IDs they return should be stored. The recommended route is version-controlled definition files synced with `ant apply`.